A data analyst needs figures from a product catalog that is split over many numbered result pages. His earlier scripts stopped after the first page, lost track of open tabs, and left browser sessions running when they finished. He does not want to write that housekeeping again.

The Stagehand plugin, which brings browser automation to Claude Code, handles these three matters automatically: pagination (content spread across successive pages), tab management, and session cleanup. The analyst's part is to state the task to Claude in plain language. One of Stagehand's example prompts fits his case closely: "Extract all product prices from this e-commerce page". Moving through pages, managing tabs, and cleaning up the session are done by the plugin.